# Decision guide: which profile takes Claude Desktop devices off the Enterprise Admin Console

Moving a Claude Desktop device off the Enterprise Admin Console is done by deploying a managed profile: a macOS configuration profile, a Windows registry policy, or the Linux file `/etc/claude-desktop/managed-settings.json`. There are two choices, and the destination decides between them.

| Where the devices go | What to deploy | Key to keep afterward |
|---|---|---|
| MDM or bootstrap delivery | The earlier profile, with `deploymentMode` set to `3p` and `disableDeploymentModeChooser` set to `true` | A key that restricts the deployment mode |
| Standard Claude Desktop | A profile of standard Claude Desktop keys that sets `forceLoginOrgUUID` | `forceLoginOrgUUID` |

Pick the first row when the configuration should again come from your MDM profile or bootstrap server. Pick the second when users are moving to an organization on standard Claude Desktop. In that case the value of `forceLoginOrgUUID` is the ID of the organization that the users move to.

The last column matters on Claude Desktop 2.37337.0 or later. What a device does when that key is absent depends on the user's standing in your admin console organization:

* **The user is still signed in and still a member.** The device goes back to the console's configuration at its next launch without asking.
* **The sign-in has expired, or you removed the user.** The app shows your organization's sign-in screen or a **Restart required** prompt in place of that return.

Removing users from the organization therefore doesn't replace the key in the profile.